At a small wealth advisory firm, a developer has been asked to give an internal AI assistant access to professional investment research. His manager wants to know what kind of content a single integration could supply before approving the work.

He points to the Morningstar connector in the Claude marketplace. According to its listing, the connector makes it simple to power AI apps and tools with what the listing calls Morningstar's trusted content. The listing says that it provides access to "a growing library of AI-ready capabilities" and names three kinds of material: global analyst research, market analysis, and key investment data.

The developer reports those three categories to his manager and notes that the description is the listing's own claim. He adds that the listing introduces the three with the word "including" and calls the library growing, so they are examples of what is available.